**What format is the organization ID in the Claude API?**

*I'm adding a database column for our org's ID from `/v1/organizations/me`. Integer? Some prefixed string? I'd like to pick the column type before I make the call.*

It is a string in UUID format, so an integer column won't fit. The Claude API endpoint `GET /v1/organizations/me` (Get Current Organization) returns an `OrganizationInfo` object, and its `id` field holds the ID of the organization associated with the API key that authenticated the request. An example value is `"12345678-1234-5678-1234-567812345678"`. Choose a column that can store a UUID or a string of that shape. The same object also carries `name` and `type`.